**Combinations in the spending order**

Combinations are sets of changes switched on together in a measured latency search, which tests speed changes to a Claude API workload on an eval. They rank last when the budget can't hold the whole plan. The order is:

1. Single-request, log and count routes.
2. The quick first pass over model configurations (model, effort and thinking mixes).
3. The first full pass of those still in.
4. Their later passes.
5. Changes measured alone on the eval, by expected saving.
6. Combinations.

Spending stops wherever the money runs out.